"Directory not found," reports a dependency-upgrade bot whose scripts expect the code at `/workspace/repo`. The project being upgraded is named `ticket-kiosk`, and the developer never said where to place it.

In Claude Managed Agents (beta), a GitHub repository joins a session through the `resources` array of CreateSession. `mount_path` is optional and defaults to `/workspace/<repo-name>`, which here is `/workspace/ticket-kiosk`. Setting it explicitly gives every project the path the scripts expect:

```json
"resources": [
  {
    "type": "github_repository",
    "url": "https://github.com/owner/ticket-kiosk",
    "authorization_token": "ghp_...",
    "mount_path": "/workspace/repo",
    "checkout": { "type": "branch", "name": "main" }
  }
]
```

`url` and `authorization_token` are both required. `checkout` takes a branch as shown, or `{"type": "commit", "sha": "..."}`; leaving it out uses the repository's default branch.